# Self-test: pick the first event for four scheduled agent jobs

In Claude Managed Agents (beta header `managed-agents-2026-04-01`), a scheduled deployment starts a session on a cron schedule and kicks it off with the events in `initial_events`. At least one starting event must be present. It can be a `user.message`, or it can be a `user.define_outcome`, which comes with a rubric that a grader uses to score the run's output. Choose the event for each job before reading the answers.

1. Every Monday the agent compiles a weekly report.
2. Every night the agent closes resolved tickets in an outside tracker.
3. Every morning the agent builds a dataset and emails it to the team.
4. A developer fills `initial_events` with one `system.message` and nothing else.

**Answers**

1. `user.define_outcome` with a drafted starter rubric. The job is one deliverable, and deployments follow the same default as sessions. A compliance scan's findings file falls in the same group.
2. `user.message`. The work consists of changing records in another system, so no artifact exists for the grader to score. Filing and escalating tickets are treated the same way, as are runs that are conversational or have no checkable output.
3. `user.define_outcome`. The email is a delivery step that follows the deliverable. A run that produces a report, a dataset or a PR keeps its outcome even when it goes on to email or post the result.
4. The list is incomplete. A deployment does accept `system.message`, unlike a session's `initial_events`, but it still needs a `user.message` or a `user.define_outcome` to start the run.